**Helm chart 3 and the reference Docker Compose file**

Helm chart 3 and the reference Docker Compose file serve the two ways of deploying a Claude Enterprise MCP tunnel: Helm on Kubernetes and Docker Compose on a Linux host. They share a starting point. Each was published for the first time in release 3.0.0 of the tunnel stack, which came out on December 15, 2026.